**Who confirms what: human checks before deploying a Claude Enterprise MCP tunnel with Helm**

Several properties of a tunnel install are for a person to verify. In this chart, `gateway` names both the pods and the proxy, and each pod runs one tunnel client alongside the proxy.

**An Owner confirms the tunnel's identity.** The setup component has no way to notice a wrong domain. Send the tunnel ID and domain from `values.yaml` to an Owner or Primary Owner, who compares them with the tunnel's page in claude.ai. On Docker Compose, the same two values come from `.env`.

**Whoever runs the cluster confirms NetworkPolicy enforcement.** The chart's policy shuts out all ingress to the pods only where the network plugin enforces it. This matters because the proxy accepts callers without authenticating them, and reaching the proxy means reaching your MCP servers.

**The engineer counts tunnel clients.** All installs of one tunnel together stay at three clients or fewer, and `gateway.replicaCount` defaults to 2. A further install keeps the same ID, domain, and routes. Beside an install at the default, it has room for one:

```yaml
gateway:
  replicaCount: 1
```

**The engineer confirms image digests.** This applies only if you built images for a forward proxy. Within the existing `gateway` and `tunnel` keys, set `repository` and `digest` under `gateway.image` for `tunnel-gateway` and under `tunnel.client.image` for `tunnel-client`. List a pull Secret in `imagePullSecrets` and create it ahead of the deployment. Then render the chart and look for your digests on the images.